**Q: I write long prompts in Claude Code and pop them into my own editor with Ctrl+G. Can the editor open where my cursor was, so I don't have to hunt for my place?**

It can, if your editor takes a line number. Claude Code 2.1.286 (September 30, 2026) improved the external editor shortcut, Ctrl+G: editors that take a line number began opening on the line your cursor is on in the prompt.

Leave the cursor on the line you want to work on, then press Ctrl+G. The improvement applied only to editors that accept a line number, so don't expect the jump from one that doesn't. If a suitable editor still opens elsewhere, check your version with `claude --version`.